Fallback in Resumable Messages (beta, Claude API) lets another model take over a turn that was refused. If that second model starts the refused text again, the customer pays for the output of both models: what the first model generated and what the second model generates. This sits alongside the general rule that no output counts toward `output_tokens` twice.